**The same Claude Code setting is defined in my home directory and in the repo. Which one applies? I assumed my personal file beats everything.**

Your user file is actually at the bottom. Claude Code reads configuration from settings layers, ranked here from highest precedence to lowest:

1. Managed policy
2. Settings passed with the `--settings` flag
3. Local settings in `.claude/settings.local.json`
4. Project settings in `.claude/settings.json`
5. User settings in `~/.claude/settings.json`

The repo's project settings therefore outrank the file in your home directory, and local settings outrank both. Lists mostly work differently: most of them, `permissions.allow` for example, merge across files, so entries from several layers are combined.